Four lines of Rust are enough to send the Claude API a parameter and read a response field when the beta Anthropic Rust SDK has types for neither. Run `cargo add serde_json` first, then write:

```rust
let params = params.extra_field("new_parameter", true);
let message = client.messages().create(params).await?;
let fields = serde_json::to_value(&message)?;
println!("{}", fields["new_field"]); // null if the response has no such field
```

The Messages call itself is the ordinary one. The outgoing parameter is handled by `extra_field()`, and the incoming field becomes reachable through `serde_json::to_value()`, with null standing for an absent field.